# Code review: parsing a flagged message in Python

This Python function reads the decoded JSON returned by `GET /v1/compliance/review/items/{item_id}`, the beta Compliance API endpoint of the Claude API for messages that Anthropic flagged.

```python
def summarize(item):
    content = item["details"]["content"]
    if item["actor"]["type"] not in ("user_actor", "api_actor"):
        raise ValueError("unexpected actor")
    return content["request"], content["response"]["content"]
```

**Comment 1: the actor check is too strict.** `actor` is null when no sender was recorded, and it can also be a `service_account_actor` or a `federated_actor`. Beyond those, new types can appear in `actor`, in a federated actor's `provider`, and in `details`, `content`, `content_unavailable_reason` and `read_reason`. Unknown types should pass through without an exception.

**Comment 2: `content` can be null.** In that case `content_unavailable_reason` explains it. `not_captured` means no copy was stored, and `stored_copy_unavailable` means a copy was stored but can't be returned.

**Comment 3: `response` can be null as well.** In `create_message` content, it is null when no response was stored, for example after a client disconnected.

```python
def summarize(item):
    details = item["details"]
    if details["type"] != "message":
        return {"unknown_details": details}
    content = details["content"]
    if content is None:
        return {"missing": details["content_unavailable_reason"]["type"]}
    if content["type"] != "create_message":
        return {"unknown_content": content}
    return {
        "actor": item["actor"],
        "model": details["model"],
        "request": content["request"],
        "response": content["response"],
    }
```

Callers should know that `request` (the `POST /v1/messages` body) and `response` (the model's `Message`) both omit thinking blocks and unpublished fields, and that `model` is null when none was recorded.